Someone rewrote the team's release checklist, and a release manager named Dede needs to see what the wiki page said earlier, before the edits.

The request for a single Confluence Cloud page is `GET /api/v2/pages/{id}`, and its `version` parameter takes a number and fetches that historical version. This comes from the endpoint reference of the confluence-api skill in Anthropic's claude-tag-plugins repository. For version 4 of page 12345, Dede sends:

```
GET /api/v2/pages/12345?version=4
```

The same endpoint has other options. `get-draft` is a boolean, and `body-format` selects the format of the page body. Several include flags are available too, among them `include-labels`, `include-properties`, `include-operations`, `include-likes` and `include-versions`. The reference also lists the similarly named `include-version`, along with `include-favorited-by-current-user-status`.